To color each part of a business status report red, yellow or green, a skill needs numbers that mark where one color ends and the next begins. In Anthropic's Small Business plugin, from the anthropics/knowledge-work-plugins repository, those numbers are SMB defaults that the owner should change to fit real targets and the business's plan. They live in `thresholds.md`, a reference file belonging to the business-pulse skill.